The systems administrator at an advisory firm will be the one granting an AI tool access to company systems, and he wants to know whether it could change records or only view them, and how to take access back. Those points were on the announced agenda of Anthropic's October 20, 2026 webinar, "Claude for Financial Advisors: Your Cowork Security and Compliance Questions, Answered." One agenda item covered which admin controls are available for connectors and plugins: read versus write access, permissions, and how to revoke them. Another covered how client data and PII (personally identifiable information) are handled in Cowork and through connectors, including retention, model training and Anthropic's access to customer data. The agenda listed these as topics, and the answers were to be given in the session by Anthropic's Dor Fledel.